**Q: Claude Desktop says it couldn't fetch its bootstrap configuration from our Claude apps gateway. What's missing?**

The gateway answered Claude Desktop's request to `/user/bootstrap` with a 404. That happens in two cases: the gateway policy that matches the user has no `desktop` key, or no policy matched the user at all. Add a `desktop` block either to the policy that applies to this user or to the `match: {}` base layer. The block doesn't need any settings inside it, because an empty one is enough:

```yaml
desktop: {}
```